At a manufacturing firm, an operations engineer looks after the systems that run Claude via AWS AI Factories. Overnight, the service behaved erratically, and the plant's planning team wants it fixed before the next shift. The engineer's contact list holds people at both AWS and Anthropic, and the firm's habit has been to email everyone at once and see who answers.

For customers who use Claude via AWS AI Factories, the split is clear. Service issues go to AWS: the engineer contacts AWS Support or the firm's AWS account team. The Anthropic account team handles a different kind of question, namely anything about the firm's Anthropic agreement. Since erratic behavior is a service issue, the engineer reports it to AWS Support and brings in the AWS account team rather than writing to Anthropic.